**Confirming that a Zoom web page has SharedArrayBuffer**

After configuring cross-origin isolation for a Zoom Meeting SDK Web app, a developer can confirm the result by answering two questions: is the shared-memory API present, and is the page isolated? The browser console is one place to ask them.

```javascript
console.log('SharedArrayBuffer:', typeof SharedArrayBuffer === 'function');
console.log('Cross-Origin Isolated:', window.crossOriginIsolated);
```

Availability is tested with `typeof SharedArrayBuffer === 'function'`, while isolation status is read from `window.crossOriginIsolated`. These are the verification checks in the Zoom plugin's SharedArrayBuffer guide.